A board-game publisher's rules bot paraphrases the rulebook, and players keep arguing over whether it got a ruling right. The developer wants exact supporting lines shown with each answer. While filling in the team's feature notes, he reaches the row on whether the option can run without data being kept.

The feature is citations on the Claude API, which returns the passages backing each claim once a `document` block has `"citations": {"enabled": True}` (Python syntax). The property in that row is called zero data retention, or ZDR. Citations are eligible for ZDR, with one condition: restrictions apply to the models that Anthropic designates as Covered Models.

An accurate entry is therefore "eligible, with restrictions for Covered Models." Model availability is a separate matter. Citations work on every model, so the developer still checks whether his chosen model is a Covered Model. The eligibility applies to `/v1/messages`.